Durable journaling is one of the upgrades that a production harness typically makes to Claude's orchestration mode example, an agent loop on the Claude API that fans tasks out to parallel subagents. The example keeps its journal in a local JSON file. The durable version replaces that file with a store meeting two requirements: it survives process restarts, and it is safe under concurrent writers across machines.